**Claude Desktop versions for sensitivity label blocking**

Sensitivity label blocking, in which the local Microsoft 365 connector blocks content carrying listed Microsoft Purview labels, depends on the Claude Desktop version:

- Before 2.37337.1: the list is ignored.
- 2.37337.1 or later: files are checked.
- 5.1231.0 or later: email is checked as well.

Update Claude Desktop before you set up the list. Devices on the `staggered` release channel receive releases later than others.